**Execution policy error when activating a virtual environment on Windows**

An execution policy error on `Activate.ps1` means that PowerShell has blocked the script that activates a Python virtual environment. It can appear during the Windows pip install of the Python Claude Agent SDK. The remedy is `Set-ExecutionPolicy -Scope Process RemoteSigned`, run before activation. With that step included, the PowerShell sequence becomes:

```powershell
Set-ExecutionPolicy -Scope Process RemoteSigned
py -m venv .venv
.venv\Scripts\Activate.ps1
pip install claude-agent-sdk
```

The first line is needed only if PowerShell blocks the script.